`Metric[]`, `Variant[]` and `Example[]` are the types of the three required arrays in a hillclimb v2 `state.json`, the file from which Claude Platform's eval report renderer builds `report.html`.

```ts
metrics:  Metric[],   // what each example is graded on
variants: Variant[],  // baseline first
examples: Example[],  // every row in the eval set
```

A state holding just these three renders fine. The top-level fields `source`, `perf_fields`, `metrics_md` and `summary` are all optional and can be added when there is data for them.